**An assistant that keeps forgetting what people like**

Users of Hana's meal-planning assistant, built on the Claude API, complain that they must repeat in every new conversation that they dislike cilantro and cook for four.

An agent that should learn user preferences across sessions should try the memory tool first. With it, the agent writes notes to persistent external storage (`/memories`) and reads them in later sessions. Compaction and tool-result clearing, the other two context-management primitives, shrink what is in the current context window rather than carrying knowledge between sessions.

Two warnings come with this use. Hana should watch her policy on PII (personally identifiable information) and sensitive data, since the notes persist. She should also watch for stale preferences: a user who changes their mind about cilantro may still have the old preference saved. Memory is only as good as the agent's judgment about what to save.